# What gets metered when Claude calls tools from a script

Three separate meters apply to programmatic tool calling on the Claude API: price, tokens and rate limits. The feature has Claude write code that calls an application's tools from a code execution container, using tool version `code_execution_20260120` or later. Suppose one script makes ten calls to an inventory tool and prints a short summary.

**Price.** The feature has no price list of its own. It follows the pricing of code execution.

**Tokens.** The ten inventory results do not appear in input or output token usage, and they are never added to Claude's context. The count covers the final code execution result and Claude's response. Sorting, totalling and filtering inside the script consume no model tokens, and packing the calls into one execution has less overhead than ten separate model turns. Calling ten tools directly takes roughly ten times the tokens of calling them programmatically and returning a summary.

**Rate limits.** Here the script is not treated as one unit. Programmatic calls fall under the same limits as regular tool calls, and each call from code execution counts on its own, so this script uses ten.

| Item | Counted as tokens | Counted toward rate limits |
| --- | --- | --- |
| Each tool call's result from code | No | Yes, the call counts individually |
| Final code execution result | Yes | Not a tool call from code |

For budgeting, one production figure helps: requests whose `tools` array holds between 10 and 49 definitions typically save 20 to 40 percent of tokens with the feature enabled. What a given application saves depends on the shape of its workload.